With Claude Sonnet 5.5, reminder frequency matters in an agent loop. The model can ignore the developer's own instructions and reminders if they come after every tool result, so a harness should not attach one to each result. When a reminder is sent, it goes in a separate mid-conversation system message after the `user` message that holds the `tool_result` blocks, and it never shares a block with the user's words.